**Q: I thought MCP gave you only two ways to register an OAuth client: set it up by hand or use dynamic registration. Is there anything else?**

There is a third. SEP-991, a Model Context Protocol (MCP) proposal created 2025-07-07, adds OAuth Client ID Metadata Documents: the client uses an HTTPS URL as its `client_id`, and that URL points to a JSON document describing the client. It joins pre-registration (manual registration with each server) and Dynamic Client Registration (DCR, sending metadata to the authorization server's register endpoint just in time). Both older mechanisms remain unchanged, and servers MAY support any combination of the three.

SEP-991 is Final and preserved as a historical record of the accepted design, so the current MCP specification and its changelog hold the authoritative requirements.